**What's the heap overflow the agent lists first in the canary threat model, and how bad did it say it was?**

That is threat T1 in the Claude Cookbook recipe "The vulnerability detection agent" (April 22, 2026), produced by `claude-opus-4-7` through the Python Claude Agent SDK. In the demo file `canary.c`, at lines 8-9, the function `parse_alpha` copies up to `n-1` bytes (at most 4095) into a 32-byte `malloc` buffer with no bounds check. An attacker's file that starts with `A` reaches it.

The refined threat model rates the impact critical: remote code execution as the invoking user, amounting to full account takeover with no sandbox to contain it. It rates the likelihood high, since a single crafted file trivially reaches the bug.